**Once a subagent's stream goes idle, I mark its job as done. Good enough?**

Exiting there is right, but calling it done is premature. When you drain one thread's stream in a Claude Managed Agents session (beta), break on `session.thread_status_idle`, then read that event's `stop_reason` the way you would for the session-level `session.status_idle`; the shape is the same. An idle thread may be awaiting input, or paused at the session's shared budget with `budget_reached`. In Python:

```python
stream = client.beta.sessions.threads.events.stream(
    thread_id, session_id=session_id
)
for event in stream:
    if event.type == "session.thread_status_idle":
        stop_reason = event.stop_reason
        break
```

Branch on `stop_reason` after the loop before deciding what happened to the task.